**Which Claude model sits at the top for ordinary customers, and is that the one I should default to?**

The most capable model Anthropic opens to all customers is Claude Fable 5.2, API id `claude-fable-5-2`. It is the current release in the Fable line, built for demanding reasoning and long-horizon agentic work, meaning tasks where the model works through many steps over a long run.

It is not the recommended default, though. For most workloads, begin with Claude Opus 5.6 (`claude-opus-5-6`). Run your evals there and raise the effort setting if the results disappoint. If the scores still fall short at higher effort, that is the point to move the workload to Claude Fable 5.2.